The thinking that Claude Haiku 5.5 does by default uses up part of `max_tokens`, the Claude API output limit (`maxTokens` in the Java and PHP SDKs, `MaxTokens` in C# and Go), so the limit should leave room for it. A lower effort level yields less thinking. Disabling it outright is allowed when effort is `high` or below:

```json
{"thinking": {"type": "disabled"}, "output_config": {"effort": "medium"}}
```